**Timestamp check on a memory write?**

*Want to update a Managed Agents memory only if it's unmodified since I read it. Can the precondition use a last-modified time?*

No. `client.beta.memory_stores.memories.update` supports exactly one `precondition` type, and it is `content_sha256`, a hash of the memory's content. It still covers your case. The precondition exists so that a read, modify, write-back cycle on a memory doesn't clobber another writer who changed it in between. In the Python SDK, keep the object from your read and pass this argument to the update:

```python
precondition={"type": "content_sha256", "content_sha256": mem.content_sha256}
```

A mismatch produces `409` (`memory_precondition_failed_error`), which is your signal to re-read and retry. Memory stores, the text collections that persist across Claude Managed Agents sessions, are in public beta under the `agent-memory-2026-07-22` header.